Before a three-week leave, a mobile developer copies his half-finished branches somewhere safe, afraid that Claude Desktop will clear out the working copies of sessions he hasn't touched. He also keeps a few working copies that he made by hand.

The copying is no longer needed for that reason. Those working copies are worktrees, separate checkouts of a Git repository. Claude Desktop v2.16120.0, released 2026-09-29, changed worktree cleanup in the Code tab: a session's worktree is kept until the session is archived, however long it sits idle. To keep one, he leaves its session unarchived, and he saves any work he wants before archiving. Worktrees that he or the Claude Code CLI creates under `.claude/worktrees` are never removed by the app.